**Q: Help! Our SAML cert expired overnight and even I can't log in to Claude to fix it, and I'm the Owner. Is there a back door with email login?**

Not while **Require SSO** is turned on. In that state every sign-in option routes through single sign-on (SSO), so once the SAML certificate or OpenID Connect client secret has expired, no one in the Claude or Claude Console organization can sign in to update it.

Contact Support from an Owner's or Primary Owner's email address. They will help you regain access so an Owner can update the credential under "Manage SSO." To avoid a repeat, note the expiry date of the certificate or client secret in your Identity Provider and rotate it ahead of time.